Status 200 together with the body below tells a Claude API caller that the user `user_01WxYzAbCdEfGhJkMnPqRsTu` is now a member of the Workspace `wrkspc_01AbCdEfGhJkLmNpQrStUvWx` with the admin role:

```json
{"type": "workspace_member", "user_id": "user_01WxYzAbCdEfGhJkMnPqRsTu", "workspace_id": "wrkspc_01AbCdEfGhJkLmNpQrStUvWx", "workspace_role": "workspace_admin"}
```

This is an example success response of `POST /v1/organizations/workspaces/{workspace_id}/members`, the endpoint named Create Workspace Member.